**Q: Respond in channels is on, yet one workspace's page says Claude Tag is "turned off for this workspace or channel" and that the org-wide setting doesn't override it. What's going on?**

That Claude Tag notice begins "These settings aren't applied while Claude Tag is turned off for this workspace or channel; the org-wide Enable Claude Tag setting doesn't override that." It means the Slack workspace was turned off on its own. On a channel's page, it means the channel's workspace was. The Team plan's **Respond in channels** switch can't override that workspace-level off state.

Your settings are saved and take effect once the workspace is back on. However, as long as your Team organization has the single switch, the admin page offers no control for that workspace setting.